Which IDs can fill an agent's required `model` field? Sorted by version number in the ID, the choices are:

- 5-6: `claude-opus-5-6`, `claude-sonnet-5-6`
- 5-5: `claude-opus-5-5`, `claude-sonnet-5-5`, `claude-haiku-5-5`
- 5-2: `claude-fable-5-2`, `claude-mythos-5-2`
- 5-1: `claude-fable-5-1`, `claude-mythos-5-1`
- 5: `claude-opus-5`, `claude-sonnet-5`, `claude-fable-5`, `claude-mythos-5`
- 4-x: `claude-opus-4-8`, `claude-opus-4-7`, `claude-opus-4-6`, `claude-sonnet-4-6`, `claude-opus-4-5-20251101`, `claude-haiku-4-5-20251001`
- Preview: `claude-mythos-preview`

These 20 IDs are the supported models for Claude Managed Agents, which is in beta.